**A failure that returns on the next turn**

Suppose an app changes a system prompt midway through a conversation with Claude Sonnet 5.6, then has the Claude API drop the invalid thinking blocks on one request. The next request sends the same blocks without that instruction and gets a 400 error. Blocks that fail the prefix check, which compares the content before them with their record, remain invalid whenever they're sent for as long as the change remains. The instruction doesn't carry forward either: `prefix_mismatch_behavior`, in beta under `thinking-binding-controls-2026-08-01`, affects just the request that includes it.